The `status` field on a `tool_result` block controls whether a tool call is finished when an application uses async tools, the Messages API feature for answering a slow custom tool right away and sending the outcome later. The value `"running"` makes the block a running result, and the call stays open. Every other `tool_result` block is a final result, which ends the call. Claude Opus 4.8 and newer models support this without a beta header of its own, and older models return a 400 error.

```json
{ "type": "tool_result", "tool_use_id": "toolu_01", "content": "Build queued.", "status": "running" }
```